# Briefing: the binder-gauntlet validation dossier

**What it is.** The binder-gauntlet skill in Anthropic's anthropics/life-sciences repository checks de novo miniprotein binder designs and writes a validation dossier. It arrives as `dossier.md` and `dossier.csv`; the CSV has one row for each design and each control (a known binder or non-binder run through the same screen). Rows are keyed by sequence, so the file joins to the panel table `designs.csv`. The skill's `references/dossier-template.md` defines the format.

**Its nine sections.**

1. Binding evidence beyond the objective, with the controls' numbers beside the designs'
2. Function or blocker activity
3. Specificity and species cross-reactivity
4. Robustness
5. Native context
6. Developability per design
7. Interface metrics
8. Candidates set aside, and why
9. What was not checked, and why

**An addition to section 1.** Late in Route A of the guide (Claude Code on a GPU machine the user controls), the user runs a held-out check costing about half a GPU-hour. One structure predictor is kept out of the design session; Claude is then asked to refold the final panel and the controls with it and to add the outcome to section 1 as the independent check. A design that this check disputes is removed from the panel.

**Checks that change a selection.** The gauntlet's checks are meant to act during the run. The guide offers two illustrations: a candidate might be dropped because it has a deamidation site in the interface, and another might be redesigned because its free face is hydrophobic.

**A companion file.** The scores that the control sequences earned in the screen are written to `controls/reference-points.md`. Part 3 of `rubric.md`, the guide's scoring rubric, asks for this table.